**I've scripted plenty of jobs with Claude Code's `-p` flag. Can I do the same with computer use, so a script has Claude click through my app's onboarding flow?**

No. Computer use isn't available in non-interactive mode, which is what the `-p` flag starts. The feature, which lets Claude open apps, click, type and see your screen, works in the Claude Code CLI only within an interactive session. For your onboarding test, start Claude Code interactively on macOS 14 or later, enable the built-in `computer-use` server in `/mcp` (it's off by default), and ask Claude to test the flow there. You also need claude.ai authentication and a plan that includes computer use.